**What combination of profile keys blocks every Claude account in Claude Duet for Mac?**

It takes two keys in the configuration profile for the preference domain `com.anthropic.aibo.macOS`, one from each pair:

1. Set `inferenceProvider` or `bootstrapUrl`.
2. Set `deploymentMode` to `3p`, or set `disableDeploymentModeChooser` to `true`.

For example, `inferenceProvider` together with `deploymentMode` set to `3p` blocks all Claude accounts. Two other values can defeat the block. `bootstrapUrl` doesn't count when `bootstrapEnabled` is `false`, so step 1 isn't met by `bootstrapUrl` in that case. Setting `deploymentMode` to `1p` lifts the block. Values count only when the profile enforces them, and sign-in limits apply the next time Claude Duet for Mac opens.